**`reason_code` says `'indeterminate'` on a Managed Agents tool call, yet I was never prompted. Shouldn't an undecided call come to me?**

Look at `evaluated_permission` on that event first. If it is `'deny'`, the server denied the call under the `auto` permission policy, and `evaluation.evaluated_permission.reason_code` records why. For such a denial the code is either `'high_risk'` or `'indeterminate'`, so seeing `'indeterminate'` doesn't mean that a prompt is due. A server-denied call never enters the `user.tool_confirmation` flow: the agent is handed an error tool result, the session continues, and a confirmation sent for that call gets a 400. Only tool-use events with `evaluated_permission === 'ask'` are waiting for your client's decision.